# Pure virtual methods in the Zoom Meeting SDK for Windows

Anthropic's knowledge-work-plugins repository on GitHub contains a partner-built Zoom plugin for Claude. Among the plugin's reference files is the "Virtual Method Implementation Guide", stored at `skills/meeting-sdk/windows/references/interface-methods.md`. It covers the Zoom Meeting SDK on Windows and has two aims: showing how to find the interface methods that a class has to supply, and showing how to implement them correctly.

In the SDK's C++ headers, a pure virtual method is one whose declaration ends in `= 0`. The guide states that the Zoom SDK needs every such method of an interface class to be implemented, platform-specific ones included. Leaving out just one produces abstract class errors at compile time.

The guide sets out four critical rules:

1. **Implement every pure virtual method.** No exceptions are allowed.
2. **Include the WIN32-conditional methods.** A method is still required when it appears inside an `#if defined(WIN32)` block.
3. **Account for the SDK version.** The set of required methods differs between versions.
4. **Use exact signatures.** Parameter names may differ from the header, but the types and their order must match exactly.

To learn which methods a listener class owes its interface, the guide offers three routes. A developer can grep the SDK headers, read the errors that the compiler prints when a method is absent, or open the interface header and look by hand for the `= 0` marker, as in this shortened example:

```cpp
class IAuthServiceEvent {
public:
    virtual ~IAuthServiceEvent() {}
    virtual void onAuthenticationReturn(AuthResult ret) = 0;  // <-- REQUIRED (= 0)
    virtual void onLogout() = 0;  // <-- REQUIRED (= 0)
};
```